`BrowserCoordinateTarget` is the Claude Messages API type for a point in the browser viewport. It has `type: "coordinate"` and two numbers: `x`, the pixels from the left edge of the viewport, and `y`, the pixels from the top edge. Each has a minimum of 0. Values are in viewport pixels, which is the same frame that a full-viewport screenshot uses.

```json
{ "type": "coordinate", "x": 640, "y": 360 }
```